An engineer at a parcel-tracking company runs an internal endpoint whose callers expect a fixed JSON body with a status, a data object, a list of errors and some metadata. She wants Claude to write those bodies, but a paragraph of friendly prose would be useless to the services on the other end.

When Claude's answer needs the format of an API response, the Claude Platform feature to choose is structured outputs. It makes Claude's response follow a JSON schema sent with the request, so what comes back is an API-ready response body that matches the schema. For her endpoint, the schema lists `status`, `data`, `errors` and `metadata`. In the Anthropic Python SDK she defines those fields in a Pydantic model, passes it as `output_format` to `client.messages.parse()`, and reads the result from `response.parsed_output`.